While reviewing a colleague's configuration, Tomás finds a single line that was meant to stop their session hosts from reporting to Anthropic:

```
CLAUDE_CODE_DISABLE_FEATURE_FLAGS=1
```

That line does less than the colleague intended. On the runner, the process that executes Claude Code cloud sessions in a self-hosted environment (public beta on Team and Enterprise plans), this variable stops feature-flag fetching. Telemetry keeps running unless `DISABLE_TELEMETRY` is set as well. If the team wants both effects, Tomás should add `DISABLE_TELEMETRY` to the runner's environment alongside the existing line. He should also check the installed version, since `CLAUDE_CODE_DISABLE_FEATURE_FLAGS` requires Claude Code v2.1.319 or later.